Par rates, DV01 and net present value (NPV) are the results of pricing an interest rate swap in the LSEG Financial Analytics Plugin. Before any tenor is priced, templates are listed by currency or index; the swaps are then priced at the tenors specified. This two-phase workflow belongs to the only tool in the plugin's `~~swaps` category, served by LSEG's LFA MCP Server as `ir_swap`.